**Session tools update: replacing web domain lists on an idle session**

A session tools update in Claude Managed Agents (beta, header `managed-agents-2026-04-01`) can change the `allowed_domains` or `blocked_domains` list of `web_search` and `web_fetch` after the session exists. The session should be idle when the update is made. From then on, the new lists govern the rest of that session. If the session is multiagent, every thread begins applying them on its next turn. The API validates the supplied `tools` on this update, just as it does at session creation.